**`projects/<project>/<session>.jsonl` in Claude Code**

`~/.claude/projects/<project>/<session>.jsonl` is the file where Claude Code keeps a conversation transcript. It records messages, tool calls, and tool results, plus the system prompt, tool definitions, and parameters of the requests sent to the model. Subagents get transcripts in the identical format under `projects/<project>/<session>/subagents/`. When the parent transcript passes the age set by the `cleanupPeriodDays` retention setting (30 days by default), the subagent transcripts are removed with it.